Executive names, titles and biographies drawn from training data would be stale and would break the rule that only S&P Global tools supply a tear sheet's data. Since none of those tools returns management information, according to the skill's instructions, any management section in a template is left out completely. Ownership details such as institutional holders, insider % or a PE (private equity) sponsor are allowed "data permitting," that is, only when the tools provide them. This is Rule 10 in the tear-sheet skill of the S&P Global plugin (anthropics/financial-services).